Priya teaches languages online and has hired a freelancer to put Zoom lessons inside her school's Electron desktop app. Before work begins, she asks whether anyone has written down what the app should do, and in what order, from launch to hang-up.

Such a guide ships with the Zoom plugin, a partner-built plugin for Claude in the anthropics/knowledge-work-plugins GitHub repository, meant for planning, building and debugging Zoom integrations. Its Meeting SDK skill has an Electron page titled "Lifecycle Workflow", stored at `partner-built/zoom-plugin/skills/meeting-sdk/electron/concepts/lifecycle-workflow.md`. That page recommends a seven-step runtime sequence for Electron Meeting SDK integrations, beginning with SDK initialization and ending with leaving the meeting and releasing SDK resources. It also explains why the order matters: controller operations attempted before successful authentication or join usually fail or do nothing.